**Does it matter whether I paste the opinion or just type the case name into the claude-for-legal case-brief skill?**

It matters a great deal, because the law-student plugin's case-brief skill sets its confidence by what you give it. With pasted case text, it extracts the holding, rule and reasoning from what is in front of it, and does so confidently. With only a case name, it works from knowledge, which the skill describes as "Worth a lot less." In that situation it tells Claude to flag every unsure line with `[UNCERTAIN: specific reason]`, to strongly recommend confirming against the actual case before the brief goes into your outline, and to say so if it doesn't know the case well enough.